Whether a performance issue is algorithmic, structural, or configuration-related is a question that can be asked before any complex profiling environment is built. Anthropic advises sorting that out first and doing it quickly. The tool it suggests for the job is Claude.ai, the browser interface where developers paste short code snippets for analysis. This advice appears in the article "Optimize code performance quickly," dated October 6, 2025.